**Q: Just confirming: if the merchant agent in Anthropic's commerce blueprint comes up with a change by itself, a human has to sign off first?**

A: Yes. In Anthropic's blueprint for commerce agents on Claude, when the merchant agent proactively suggests a change, a person approves it before anything goes live. The merchant agent is the one that supports the people running the store, with abilities such as tracking inventory and recommending pricing and promotions. Anthropic describes the approval step as meaning that users get the final say while their agent watches the store.